Project Artifact, the Claude plugin that publishes project status pages as claude.ai artifacts, backs each artifact with a per-project config stored on the user's machine. When the user refreshes the artifact, the plugin re-gathers live state and redeploys the page to the same URL. It then reports only what changed since the last render. Because the address stays the same, the team sees the latest status at a single stable link.